Structured outputs is the Claude API feature to prefer when requesting JSON from Claude Sonnet 5.5, wherever it is available. The developer supplies a schema, and the response text comes back as JSON that conforms to it. Nothing has to be parsed out of surrounding prose. Asking for JSON in the prompt is the fallback for cases where the feature can't be used.